**Q: Someone told me Tidio was the first company in the world to ship a chatbot product on Claude. True?**

Close, but Tidio was second. Anthropic's customer story says that in mid-2023 Tidio became the second company worldwide to release a Claude-powered conversational AI product. Tidio is a customer service platform focused on e-commerce, and its local market is Poland, where the story says Claude's capabilities helped it stand out significantly. Its Claude-powered AI agent, Lyro, handles customer interactions across multiple channels, among them live chat and email support.